**Drafting a ticket list for moving our Claude integration off Amazon Bedrock and onto Claude Platform on AWS. Which categories need a ticket?**

Plan for nine. Eight are changes to the integration: the SigV4 signing context, the base URL, the API format, the model IDs, the SDK client and its package, the streaming format, the request headers, and region availability. The ninth is the new Anthropic organization that Claude Platform on AWS provisions for you.

SigV4, the AWS request-signing method, doesn't need a replacement ticket. It remains supported, and only the context you sign with changes. How large the API format and streaming tickets are depends on whether you start from `bedrock-mantle` (already the Messages API) or `bedrock-runtime` (InvokeModel and Converse).